**List External Storage (Claude API, beta)**

List External Storage is an endpoint in the beta part of the Claude API. It is called with the HTTP method `GET` on the path `/v1/organizations/external_storage`, and it returns the External Storage entries that belong to the organization. Results are ordered newest first, so the most recent entry sits at the start of the list.

```
GET /v1/organizations/external_storage
```